A developer who has never built user interfaces needs to make a change in her company's web app and doubts that she can manage it in unfamiliar code. Bradley Axen, Head of AI Capabilities at Block, described a comparable position in an interview with Anthropic published October 8, 2026. He is not a front-end developer by trade, yet he said a bunch of local skills on his laptop make it possible for him to work in the web front end of Square, Block's product for sellers. Axen offered this as an example of individuals learning what works with AI. He went on to say that organizational maturity comes when such context is remembered at a system level rather than held by one person.